**Our team reaches the Claude API through a gateway. I thought exporting `ANTHROPIC_BASE_URL` was the only way to make `ant` use it. True?**

There is also a flag. `--base-url` is a global flag of the Anthropic CLI (`ant`), and it overrides the API host:

```sh
ant models list --base-url "$GATEWAY_URL" --format json
```

Here `GATEWAY_URL` is a shell variable of your own that holds the gateway's address. The `ANTHROPIC_BASE_URL` environment variable overrides the host as well, with one version-specific catch: from `ant` 2.17.0, passing `--profile <name>` makes a request ignore `ANTHROPIC_BASE_URL`, along with `ANTHROPIC_API_KEY` and `ANTHROPIC_AUTH_TOKEN`.